Seven techniques for minimizing Claude's hallucinations share one limit. Allowing uncertainty, grounding in direct quotes, verifying with citations, chain-of-thought verification, best-of-N verification, iterative refinement and external knowledge restriction all reduce hallucinations (factually incorrect or context-inconsistent text) significantly, yet they don't eliminate them entirely. Critical information should therefore always be validated, especially when a high-stakes decision depends on it.